The managed IAM policies for Claude Platform on AWS are a set of five that AWS supplies ready to attach. Their names are `AnthropicFullAccess`, `AnthropicReadOnlyAccess`, `AnthropicInferenceAccess`, `AnthropicLimitedAccess` and `AnthropicSelfHostedEnvironmentAccess`. Each one grants IAM actions in the `aws-external-anthropic` namespace, and each one applies to `Resource: "*"`. None of the five is tied to a particular workspace ARN.